# Decision guide: `disableWorkflows` or `allowedProviders` for Claude Code gateway sessions

An admin who has turned off dynamic workflows on the Claude Code admin settings page can still find them running in sessions routed through an LLM gateway, a service that forwards model requests to a provider. A session is routed this way by `ANTHROPIC_BASE_URL`, and that variable has several possible origins: a developer's shell, or a settings file such as the `.claude/settings.json` inside a repository. Two keys address the problem. Either one goes in a managed settings file or an MDM policy.

**Choose `disableWorkflows` when gateways are acceptable and only the feature must stay off.**

```json
{
  "disableWorkflows": true
}
```

Dynamic workflows remain off, including in sessions that go through a gateway.

**Choose `allowedProviders` when gateways should not be used at all.**

```json
{
  "allowedProviders": ["anthropic"]
}
```

With this value, Claude Code refuses to start any session that uses an LLM gateway. It also refuses sessions on a cloud provider such as Amazon Bedrock, so this option is wrong for an organization whose developers need those sessions. It requires Claude Code v2.1.285 or later.

| Need | Key | Value |
| --- | --- | --- |
| Keep the gateway, keep workflows off | `disableWorkflows` | `true` |
| Refuse gateway and cloud provider sessions | `allowedProviders` | `["anthropic"]` |

**In both cases, count the delivery sources.** If managed settings arrive from more than one place, such as a file plus server-managed settings, whichever key you picked should be set identically in each one.